**What can a new Anthropic service account do?**

*I created a service account with Terraform and assumed that it comes with its own permissions. Where does its access really come from?*

A service account on the Claude API is only an identity. Its abilities come from its workspace memberships and from the federation rules that target it, which let a workload obtain a token acting as the account.

Two settings bound each token: the rule's `oauth_scope` and the account's `organization_role`. The token gets only what both allow. In the Anthropic Terraform provider, `organization_role` is an optional argument on `anthropic_service_account` that sets the account's role in the organization, and it defaults to `developer`. Managing organization resources, for example, takes the `org:admin` scope together with the `admin` role.